A platform engineer has to put a date on a planning document. His company won't approve a coding assistant that arrives through a chain of JavaScript packages, and he is curious how long it took another large company to get around that obstacle.

Anthropic's case study of Stripe reports that Scott MacVicar, who leads Stripe's developer infrastructure team, worked directly with Anthropic to produce an enterprise binary version of Claude Code. The process took two to three months of testing and iteration. The result was a signed binary that bypassed the npm dependency chain, the set of JavaScript packages that had posed security concerns, and it could be deployed safely across Stripe. The two to three months describe Stripe's own collaboration with Anthropic on building and testing that binary.